**Trimming unused tools from a request that has Skills**

*I inherited a Claude Messages API integration. It lists two Agent Skills in `container.skills` and also includes the code execution tool. We only produce Word documents and never ask Claude to run code. Can I delete the tool?*

Keep it. The code execution tool is what supplies the container, and that container is where Agent Skills run on the Messages API. It may look unrelated to making documents, but your two Skills depend on it.

A Messages API request that uses Skills has two required parts: the `container.skills` list, with a `type` and a `skill_id` for every Skill, and the code execution tool. The tool stays as long as the list does.